Copying a `thinking` setting from a JSON request body into Ruby raises a naming question for the option that controls thinking block text in the Claude Messages API. If the Ruby code uses a plain hash, the name carries over as `display:`, as in `{type: "adaptive", display: "omitted"}`. If it uses the typed class, the name gains a trailing underscore and becomes `display_`.